The first kept message in on-demand compaction (Claude API beta `compact-2026-09-04`) is the message right after the ones that get summarized into the `compaction` block. It must not be something the API would merge into the last summarized message. Two kinds are ruled out: a message with the same role as the last summarized one, and a `role: "system"` message. If the summarized part ends on a `user` message, for example, the next message cannot be another `user` message.